**Checking whether a bulk job is done, in C#**

A comic-book shop's inventory app has a "Refresh" button. Staff send a stack of issue synopses to Claude in the morning, and the button should say whether the job is ready. The developer's stopgap is a guess based on how many minutes have passed.

The guess can go, because the Message Batches API reports the state of a batch, meaning a group of requests submitted together. In the Anthropic C# SDK, `client.Messages.Batches.Retrieve` takes the batch's ID and returns its current state. Processing has finished when `ProcessingStatus` equals `"ended"`.

```csharp
batch = await client.Messages.Batches.Retrieve(batch.ID);

if (batch.ProcessingStatus != "ended")
{
    Console.WriteLine("Still working");
}
else
{
    Console.WriteLine("Ready");
}
```

In this handler, `client` is an `AnthropicClient` and `batch` is the object first returned by `client.Messages.Batches.Create`. Each press of the button fetches a fresh copy before reading the status.